**Giving unattended Sentry autofix sessions their own Sentry login**

Claude Code keeps its Sentry OAuth session to itself, so sessions that a webhook starts in the Sentry autofix quickstart need a separate credential in an Anthropic vault. Obtaining it takes an MCP OAuth flow with three parts: discovery, dynamic registration and PKCE. The outcome is saved as an `mcp_oauth` vault credential, and a validation probe then tests it. All of this is implemented in `src/sentry-login.ts`, which `npm run sentry-login` runs.